**Silence on a Mac**

Lucía, an iOS developer, set up Claude Code to alert her when it needs input. Nothing ever pops up: no banner, no error and no permission prompt.

Her `Notification` hook, a shell command Claude Code runs when Claude is waiting for input or permission, uses `osascript`. On macOS, `osascript` sends notifications through the built-in Script Editor app. When Script Editor lacks notification permission, the command fails silently, and macOS never asks for the permission. To make Script Editor show up in the notification settings, she runs this once in Terminal:

```bash
osascript -e 'display notification "test"'
```

No notification appears at this stage. Lucía then opens **System Settings > Notifications**, finds **Script Editor** in the list and turns on **Allow Notifications**. Running the same command again confirms that the test notification now shows.